**Worked Example: Editing Memory Store Metadata in the Claude API**

Suppose a memory store, the Claude API's named container for agent memories, has this metadata:

```json
{"team": "search", "stage": "draft", "ticket": "A-12"}
```

The goal is to change `stage` to `live`, add an `owner` key, drop `ticket` and leave `team` alone. The beta Update a Memory Store endpoint treats its `metadata` parameter (an optional map or null) as a set of changes, so one request covers all four intentions:

```bash
curl https://api.anthropic.com/v1/memory_stores/$MEMORY_STORE_ID \
    -H 'Content-Type: application/json' \
    -H 'anthropic-version: 2026-10-21' \
    -H 'anthropic-beta: agent-memory-2026-07-22' \
    -H "Authorization: Bearer $ANTHROPIC_API_KEY" \
    -d '{"metadata": {"stage": "live", "owner": "rina", "ticket": null}}'
```

Each key is handled by its own rule. A string value replaces an existing key, which is what happens to `stage`, or adds a missing one, which is what happens to `owner`. The `null` removes `ticket`. Because `team` is absent from the request, it keeps its value. The metadata becomes:

```json
{"team": "search", "stage": "live", "owner": "rina"}
```

Three pairs remain, well under the maximum of 16 that a store's metadata may hold after a change. The keys fit the permitted length of 1 to 64 characters, and no value approaches the 512-character ceiling.

The call returns a `BetaManagedAgentsMemoryStore` object, and its `metadata` field is where to confirm the result. The sample 200 response for this endpoint also has `id`, `name`, `description`, `created_at`, `updated_at`, `archived_at` and `type`, the last of which is `"memory_store"`.